Knowledge cutoffs for four Claude models fall on two dates. Claude Opus 5.6 and Claude Sonnet 5.6 have a reliable knowledge cutoff of October 2026, while Claude Fable 5.2 and Claude Haiku 5.5 have June 2026. The term means the date through which a model's knowledge is most extensive and reliable. For Claude Opus 5.6, the separately listed training data cutoff is October 2026 too.